**Q: My understanding is that an independent legal benchmark ranked Claude first, and that's the result Harvey cites. Correct?**

Not quite. The benchmark, BigLaw Bench, is proprietary to Harvey, the legal AI company, so the result is Harvey's own report rather than an independent ranking. BigLaw Bench measures how well an AI completes real-world legal tasks. As for placement, the key results in Anthropic's case study on Harvey describe Claude as achieving one of the highest performance scores on it. Niko Grupen, Harvey's Head of Applied AI, put it this way: "We found that Claude is one of the highest performing models on our evaluations." The case study does not give a numeric score or name the Claude model version that was tested.